The macOS versioning and compatibility reference in the partner-built Zoom plugin for Claude gives two related pieces of advice for apps built on the Zoom Video SDK for macOS. Within each release, desktop framework integration and signing settings should be kept stable. After an upgrade of the SDK, framework linkage and app entitlements should be revalidated.